Anthropic's Agent Skills webinar makes a specific time claim about automating repetitive work with Claude: tasks that take hours can become 3-minute workflows. By the webinar's account, the method is to encode an organization's expertise and unique workflows into reusable Skills, and it teaches best practices for creating skills of that kind.